**User events in Claude Managed Agents**

User events are the messages a client sends to a Claude Managed Agents session. Like all events, they are named in the `{domain}.{action}` pattern and carry a `processed_at` field, where null means the event is queued. There are six:

```
user.message
user.interrupt            (stop mid-execution)
user.custom_tool_result
user.tool_confirmation    (allow or deny gated tools)
user.define_outcome
user.tool_result          (self-hosted only)
```